**Q: What practical results were reported for researchers using FutureHouse's agents?**

Anthropic's case study on FutureHouse, a life sciences nonprofit, reported two concrete benefits from its Claude-powered agents. Researchers completed literature reviews in days instead of months, and drug discovery teams identified promising candidates more efficiently. The case study tied both results to the agents' agentic workflow, in which an agent evaluates the information it finds and may run a different search afterward. It also said that automating information-intensive tasks frees researchers to focus on creative hypothesis generation. No numerical figure was given for the drug discovery gain.